`Dictation error:`, `Couldn’t load cloud sessions` and `Cloud sessions could not be loaded` are messages from the Claude Code VS Code extension. When you see one of them while behind a proxy, it points to a single troubleshooting case: dictation or the Cloud tab failing behind a TLS-inspecting proxy. Being behind a proxy is the condition for reading the messages this way.